**Allow, block, modify, or add context**

Allowing an operation, blocking it, changing its input, and injecting context into the conversation are the outcomes that a Claude Agent SDK hook can express through its output object. That object comes from your own code, which is handed the details of the agent event and decides what to return. The SDK's name for this piece of a hook is the callback function.